A messaging bridge between Discord and Claude Code, with access control included, is available as a plugin in the Claude plugin marketplace. It gives Claude Code a Discord channel and comes with its own controls over access. On claude.com, this plugin appears in the marketplace under the plain name Discord, at claude.com/marketplace/plugins/discord.